The agent reports that the wedding seating chart is finished, yet the event-planning startup's developer can't find the file, because the container has already been removed. Sessions here run on Claude Managed Agents (beta) in the spawn-script setup, where a script on the host launches one self-hosted sandbox per session.

To keep the deliverables, the script creates a host directory and mounts it at `/workspace`:

```bash
mkdir -p "/host/outputs/$ANTHROPIC_SESSION_ID"
exec docker run --rm \
  -e ANTHROPIC_SESSION_ID -e ANTHROPIC_WORK_ID \
  -e ANTHROPIC_ENVIRONMENT_ID -e ANTHROPIC_BASE_URL \
  -e ANTHROPIC_WORK_SECRET \
  -v "/host/outputs/$ANTHROPIC_SESSION_ID":/workspace \
  your-image
```

The path `/host/outputs` is only an example, and the directory is yours to choose. After the sandbox exits, the seating chart can be retrieved from that session's folder. Expect more than the final file there, since the mount also collects the downloaded `skills/` tree and any intermediate files.